After a developer raises `max_tokens` to 30,000, the TypeScript backend of a comic-script tool throws `AnthropicError` on a call to Claude Opus 5.5. The model allows 128K output tokens, so he suspects an API limit he missed.

The Claude API has no such rule. The refusal comes from the SDK, which declines a non-streaming request when `max_tokens` is over 21,333. The error type depends on the language:

| SDK | Raises |
| --- | --- |
| Python | `ValueError` |
| TypeScript | `AnthropicError` |
| Ruby | `ArgumentError` |

The check applies only without streaming, which gives two fixes. He can stream the request, and still get one complete message from the stream, or keep `max_tokens` at 21,333 or below. Since the limit covers thinking as well as text, streaming suits a long script better.